**Halfway through a tool call my server sometimes needs the user, say to confirm a delete or log in somewhere. Can MCP handle that?**

Yes, through elicitation, which lets a Model Context Protocol (MCP) server pause mid-tool call to ask the user for input. Anthropic describes two modes. Form mode sends a simple schema that the client renders as a native form, useful for requesting a missing parameter, confirming a destructive action or disambiguating options. URL mode hands the user to a browser, for completing downstream OAuth, taking a payment or collecting any credential that should never transit the MCP client. As of April 22, 2026, form mode was supported broadly, while URL mode was supported in Claude Code, with more clients in progress.